**Keeping a plugin inventory client working when new strings appear**

A script that raises an exception on an unfamiliar `reach` value, component type, scan field value, marketplace `source`, or error code can break without any change on its own side. None of these strings has a fixed set of values, and new ones might arrive at any time. The client should handle an unfamiliar one as an ordinary unknown string and carry on. This is how the Claude Enterprise Plugins API expects unrecognized values to be treated.